Windsor.ai for Social Ads, a plugin in the Claude marketplace, creates different things on different platforms, according to Windsor.ai's listing. On Meta Ads it can create campaigns, ad sets, ads and lead forms, plus three kinds of audience: website, lookalike and customer list. On TikTok Ads it can create campaigns, ad groups and ads. On LinkedIn Ads it can create company list audiences and ads from existing posts.